Is the connector in an MCP tunnel deployment a kind of Managed Agent? On Claude Platform, where MCP tunnels are in research preview, the two are unrelated. The connector dials out from your network to Cloudflare's edge servers (the tunnel edge) and relays encrypted traffic between those servers and Anthropic's routing proxy. You may see it called the tunnel connector or the outbound connector, and its canonical name is cloudflared.